A DFS link in the path of an attached network folder limits what the agent can do there in Claude Desktop on third-party (3P) on Windows. Any attached folder below a DFS link works with the agent's file tools only, and shell commands cannot reach it. This holds even if the drive was mapped and reachable when the sandbox VM started. Copy the files to a local folder to run a script or build against them.